**Do I have to hand-edit every schema that has unsupported constraints?**

*We have dozens of existing models full of numeric limits, and rewriting them all for Claude sounds grim.*

Often you don't. Most of the SDK helpers for Claude's structured outputs can transform a schema that uses unsupported constraints, such as the numerical keywords `minimum` and `maximum`. Note the word "most": not every helper does it, so confirm the behavior of the one you use. If an unsupported feature does reach the Claude API, the request fails with a 400 error that includes details. Those details are the place to start when you fix a schema by hand. Some rules and limits also differ on Claude 5.5 and earlier models.